# Troubleshooting: PHP Constraints Missing From the Sent Schema

**Product:** Claude API structured outputs, Anthropic PHP SDK. Structured outputs constrain Claude's response to a JSON schema, which this SDK derives from your PHP class.

**Symptom:** You inspect the schema going to the API and cannot find the `minLength` or `maxLength` keywords that you declared.

```php
use Anthropic\Lib\Attributes\Constrained;
use Anthropic\Lib\Concerns\StructuredOutputModelTrait;
use Anthropic\Lib\Contracts\StructuredOutputModel;

class Signup implements StructuredOutputModel
{
    use StructuredOutputModelTrait;

    #[Constrained(description: 'Display name', minLength: 2, maxLength: 40)]
    public string $name;

    #[Constrained(format: 'email')]
    public string $email;
}
```

**First check:** The class definition is correct. It implements `StructuredOutputModel`, pulls in `StructuredOutputModelTrait`, and applies limits through the `Constrained` attribute from `Anthropic\Lib\Attributes`.

**Cause:** The behavior is intended. Five keywords are handled on the client side: `minimum`, `maximum`, `multipleOf`, `minLength` and `maxLength`. For each one, the PHP SDK takes the keyword out of the outgoing schema, appends it to that field's description, and later validates the response against it.

**How to confirm:** Look at the description for `name` in the outgoing schema, where the length limits have been appended. Then look at `email`, which still carries its `format`. That keyword belongs to the API-enforced set, whose full membership is `description`, `format`, `const`, `itemClass` and `minItems` (the last only for 0 or 1).

**Resolution:** No change to the class is needed. The limits on `$name` remain in force as SDK validation of the response, while the format on `$email` is enforced by the API through the schema.